The `cold-start-interview` skill of the `product-legal` plugin (Anthropic's anthropics/claude-for-legal repository) has a migration step. It applies when a populated CLAUDE.md, meaning one with no `[PLACEHOLDER]` markers, sits at the old cache path but no file exists at the config path:

```
old cache path: ~/.claude/plugins/cache/claude-for-legal/product-legal/*/CLAUDE.md
config path:    ~/.claude/plugins/config/claude-for-legal/product-legal/CLAUDE.md
```

In that case the skill tells Claude to copy the file to the config path and show the user what was migrated.